An online bookstore's deployment template has two secret slots for its Claude integration: one string for ordinary requests and one for administrative scripts. While migrating the recommendation service to Google Cloud, the developer looks for where to generate both secrets.

Neither applies on Claude Models on Google Cloud (Anthropic managed), the Claude API that Anthropic runs and a Google Cloud project reaches. API keys aren't supported on this offering, and that includes Admin API keys. Requests authenticate with Google Cloud credentials, since Google Cloud handles access and billing.

He can remove both slots and have the service and the scripts authenticate with Google Cloud credentials. The Admin API is still available for managing workspaces. What an identity may do depends on IAM permissions. For example, among the three predefined roles, only `roles/claude.admin` allows usage, cost, and Safety Cases API (beta) calls.